Checking contrast ratios, accessibility, information hierarchy or general usability on a prototype or one-pager is something you can request in the same chat that produced it. A message such as "Review this page's contrast ratios and information hierarchy" asks for an assessment of the work rather than a new design. That is the collaborator role of Claude in Claude Design, Anthropic's feature for making visual work through conversation: Claude gives feedback on designs in addition to generating them.